"Never run commands" appears three times in the system prompt of a museum's exhibit-label writer, because the agent holds tools that its job never calls for. The developer would prefer those tools simply be switched off.

Claude Managed Agents (beta, header `managed-agents-2026-04-01`) supports starting from nothing. On the agent toolset, set `default_config.enabled` to `false`, then enable only the tools the agent needs. If the label writer's work is limited to looking up background on artworks, that might mean `web_search` and `web_fetch`.

The setting's spelling depends on the SDK language: Java and PHP use `defaultConfig.enabled`, and C# and Go use `DefaultConfig.Enabled`. The aim is the smallest tool set that does the job. Each tool that stays on still needs its own `permission_policy`, and each web tool its own `allowed_domains` list.